**Support reply: preparing a mixed folder of files for Claude**

> We call the first-party Claude API and have a folder holding `handbook.docx`, `budget.xlsx`, `orders.csv`, `notes.md` and an image-heavy `manual.pdf` that we query daily. Can each go in a `document` block?

Three of the five can go in their current format, and two need converting. A `document` block is the Messages API content block that hands Claude a file.

**`handbook.docx` and `budget.xlsx`.** Word and Excel files are binary formats, which `document` blocks do not support. Convert each one to text or to PDF before sending it.

**`orders.csv` and `notes.md`.** These are plain text, like .txt files, and can be used directly. Upload them to the Files API under the MIME type `text/plain`, then reference each by its `file_id`, the identifier of the uploaded file. With the Python SDK:

```python
client = anthropic.Anthropic()

with open("orders.csv", "rb") as f:
    file_upload = client.files.upload(file=("orders.csv", f, "text/plain"))
```

**`manual.pdf`.** Daily use makes this a Files API case as well. A PDF that is large or needed again and again is best uploaded a single time and cited by `file_id`. Should you move to another platform, confirm that it supports `file_id` sources.

One caution applies to the manual. Uploading it does not ensure success, since a request with a large PDF can fail below the page limit even with the Files API. If that happens, split the manual into sections. Reducing the resolution of its embedded images may also help, because Claude's PDF support processes every page as an image.